**SigV4 for Managed Agents workers on Claude Platform on AWS**

SigV4, used with AWS IAM, is one of two ways that a self-hosted environment worker for Claude Managed Agents (beta) can authenticate on Claude Platform on AWS. An API key generated in the AWS Console is the second. The worker is the process on your infrastructure that claims queued sessions and runs the agent's tool calls, and environment keys from the Claude Console don't work for it on this platform.